An infrastructure engineer at a car-sharing company is proud that a single pipeline run builds everything from nothing. She wants that pipeline to give itself administrative rights over the company's Claude organization too, with no manual step.

Claude Platform requires one manual step here. For CI or other automation to use the Workload Identity Federation (WIF) endpoints of the Admin API, it needs a federation rule, the setting that lets a workload exchange its identity token for an access token. The rule must have `oauth_scope: org:admin` and target a service account whose `organization_role` is `admin`.

That rule has to be created in the Claude Console. Giving a workload organization-admin access is meant to be a deliberate human action, and automation cannot bootstrap it for itself. The step happens once for each organization, so her runbook needs one Console task per organization before the pipeline takes over.